Webhooks are what the `build-zoom-rest-api-app` skill in the partner-built Zoom plugin (anthropics/knowledge-work-plugins) recommends over polling the Zoom REST API. They deliver events in real time, while polling every minute wastes API quota. The skill's handler checks for the `meeting.started` event, processes the payload and responds with status 200:

```javascript
app.post('/webhook', (req, res) => {
  if (req.body.event === 'meeting.started') {
    handleMeetingStarted(req.body.payload);
  }
  res.status(200).send();
});
```